**`secret_name` and substitution at egress**

`secret_name` is the key of an `environment_variable` credential in a Claude Managed Agents vault, and its value is the environment variable's name. Inside the sandbox, that variable holds only an opaque placeholder. The real secret replaces the placeholder at egress, after the request has left the sandbox, under two limits: the request must go to one of the credential's allowed hosts, and the placeholder must be in the headers or body. A secret in the URL path is never substituted. Self-hosted sandboxes do not yet support this credential type.